**Finding peers when the user names none**

Three to five public peers are what Claude is told to find when a user requests a banking tear sheet without naming comparable companies. It identifies them with the competitors tool and retrieves four figures per peer: enterprise value to revenue and enterprise value to EBITDA, both on a next-twelve-months (NTM) basis, plus revenue growth % and EBITDA margin %. A user who does supply comparables gets each of those companies queried instead. This is how trading comps are sourced under Query 3 of the IB/M&A reference in S&P Global's tear-sheet skill.